Escalation-flagger, a skill in Anthropic's commercial-legal plugin (anthropics/claude-for-legal), matches a contract issue to the escalation matrix with three questions in a fixed order:

```
Is the issue an automatic trigger?
  → YES: escalate to [person named for that trigger]
  → NO: continue

Is the contract value above the reviewer's threshold?
  → YES: escalate to whoever has authority at that dollar level
  → NO: continue

Is the term deviation outside all documented fallbacks?
  → YES: escalate to whoever can approve non-standard terms
  → NO: reviewer can approve — no escalation needed
```

An automatic trigger is an always-escalate item, and fallbacks are the positions documented in the team's playbook.